"Possible" versus "always" sums up how a 400 differs across Claude model versions when a client edits history, replays earlier `thinking` blocks and leaves `prefix_mismatch_behavior` unset. The error is possible but uncertain on Claude Fable 5.1, and guaranteed on Claude Mythos 5.2 and Claude Fable 5.2. Apart from that, anyone who knows how Claude Fable 5.1 treats edited conversations already knows the rules for the 5.2 pair. The mechanism behind the error is the Claude API's preserved-thinking prefix check.